# Tracing one incoming request through webhook verification (Claude Managed Agents, Java)

Suppose an HTTP request arrives at a Java service that receives webhooks from Claude Managed Agents (beta). Three inputs decide whether it becomes a trusted event, and they reach the Anthropic Java SDK by different routes.

**The secret is there first.** At startup the service built its client with `AnthropicOkHttpClient.fromEnv()`. A client made this way reads the verification secret from the environment variable `ANTHROPIC_WEBHOOK_SIGNING_KEY`. The handler therefore has no secret to pass along, and its parameters need only the body and the headers.

**The body travels untouched.** The handler keeps the request body exactly as it was received. It does not parse the payload into an object and serialize it again, since `.body(...)` expects the original.

**The headers change container.** They start as a `Map<String, List<String>>` and are copied into the SDK's `Headers` type with `putAll`.

```java
import com.anthropic.core.UnwrapWebhookParams;
import com.anthropic.core.http.Headers;

var params = UnwrapWebhookParams.builder()
    .body(rawBody)
    .headers(Headers.builder().putAll(requestHeaders).build())
    .build();

var webhookEvent = client.beta().webhooks().unwrap(params);
```

**The call has two exits.** `unwrap` validates the signature and the timestamp. On success it returns the event already parsed, so authentication and parsing take a single call. Otherwise it throws `AnthropicWebhookException`, and `webhookEvent` is never assigned.

This fixes the order of work in the handler. Code that acts on the event belongs after the `unwrap` line and uses its return value, while code that handles a rejected request belongs in a `catch` block for `AnthropicWebhookException`.